Opening a new AWS account takes weeks at one university, and two groups are waiting. The library runs a catalog helper and the athletics office runs a scheduling bot, each under a separate Anthropic organization on the Claude API. Both want safety records written to storage that the university owns, and the platform engineer hopes one account will do.

It will. For customer-owned storage under Enterprise Frontier Safeguards (EFS), in beta for eligible organizations, several Anthropic organizations can share an AWS account. Buckets and keys are not shared: every organization needs a bucket of its own, with its own KMS key, and using a bucket ties it to one organization.

The engineer therefore creates two Amazon S3 buckets and two KMS keys in the existing account. Each bucket also needs its own CloudFormation stack or its own Terraform folder.